**Reference card: the C# `Thinking` property by Claude model**

In the Anthropic C# SDK, `MessageCreateParams.Thinking` configures the reasoning that Claude does before replying. A thinking budget is a token allowance, written `new ThinkingConfigEnabled { BudgetTokens = N }`. Adaptive thinking, written `ThinkingConfigAdaptive`, lets Claude choose the amount.

| Model | `Thinking` omitted | Budget sent |
|---|---|---|
| Opus 4.7, Opus 4.8 | meant no thinking | 400 |
| Claude Opus 5 | adaptive thinking, on by default | 400 |
| Claude Opus 5.5, Claude Opus 5.6, Claude Sonnet 5.6 | thinking is always on | 400 |

For the models in the last two rows, an explicit `ThinkingConfigAdaptive` and an omitted `Thinking` amount to the same request.

**Where budgets stand.** The removal covers Opus 4.7+, Sonnet 5+ and Fable / Mythos 5/5.1/5.2, all of which return a 400 if a budget arrives. On Opus 4.6 and Sonnet 4.6 the budget is deprecated. It remains the mode for older models, subject to two limits: `N` has a minimum of 1024, and it must stay under `MaxTokens`.

**Adjusting depth on always-on models.** Claude Opus 5.6, Claude Sonnet 5.6 and Claude Opus 5.5 reject disabled thinking as well as budgets, each with a 400. Change `OutputConfig.Effort` to get deeper or shallower reasoning from them.

**Assignment syntax.** Whichever variant applies, construct it directly inside the object initializer. `ThinkingConfigParam?` converts implicitly from the concrete classes, so no wrapper is written:

```csharp
// Claude 4.6+ models
Thinking = new ThinkingConfigAdaptive { Display = Display.Summarized },

// Older models, with MaxTokens above 2048
Thinking = new ThinkingConfigEnabled { BudgetTokens = 2048 },
```

A request contains only one of these two lines.